**Only when a chat needs them**

**Only when a chat needs them** is one of two options in the **Connectors in new chats** menu, found in **Settings > Capabilities** on claude.ai and in the Claude desktop app. With it selected, Claude searches for a connector tool, an action it can take in a linked service, when your request calls for one. The benefit is more room in the chat for your messages and files. The tradeoff is that Claude may take an extra step first.